**Q: Our SIEM already reads the Activity Feed from Claude's Compliance API. I think we can pick up sensitivity label IDs there without wiring up another endpoint. Is that so?**

Yes. Microsoft Purview sensitivity label IDs appear in a new field on upload events in the Activity Feed, so your SIEM can read them from the same feed with no new endpoint. Anthropic's example is setting an alert for the ID of your Highly Confidential label. The IDs are read from Word, Excel, PowerPoint, and PDF files, and not every label or upload is covered. The feature was in beta for Claude Enterprise as of December 9, 2026, with availability varying by organization.